The 12-task golden eval (`evals/golden.jsonl`) in the support-desk example of anthropics/single-agent-loop-kit had gaps that the 2026-10-08 plan wrote down. No task checked that a full street address stays out of the reply, since t07 checked only the action. No task asked to return an order that had not been delivered. And no task had the customer push for an ineligible return, as t05 and t06 asked once, politely.